Research, deal work, analysis, claims, model reviews, and reporting are kinds of work that financial services organizations are doing with an AI from Anthropic, and the company says there are further uses beyond these. The AI in question is Claude, and the list comes from the foreword of Anthropic's guide titled "Claude for the financial industry."